An accountant, Ravi, trusts the small calculator program his developer wrote and wants the company's agent to run it on figures he supplies instead of working out the answer another way.

The Claude Cookbook tutorial "The chief of staff agent" (September 12, 2025) shows this with the Python Claude Agent SDK. The options list the Bash tool, which can run Python scripts, along with Read. `cwd` points to the agent's directory, and the query names the script and its input values.

```python
from claude_agent_sdk import ClaudeAgentOptions, ClaudeSDKClient

MODEL = "claude-opus-5-5"

messages = []
async with ClaudeSDKClient(
    options=ClaudeAgentOptions(
        model=MODEL,
        allowed_tools=["Bash", "Read"],
        cwd="chief_of_staff_agent",
        setting_sources=["project"],
    )
) as agent:
    await agent.query(
        "Use your simple calculation script with a total runway of 2904829 and a monthly burn of 121938."
    )
    async for msg in agent.receive_response():
        messages.append(msg)
```

Ravi's developer substitutes their own directory, script description and numbers.